**Isn't Chatbase's end goal to remove humans from customer support entirely?**

No. Founder Yasser Elsaid said in Anthropic's case study, "You need humans for the human aspect. Customers want to know there is a human on the other side they can reach if they need to." At the time of the case study, Chatbase, whose support platform uses Claude, was streamlining its human-in-the-loop approach, in which people oversee the AI's work, so that oversight could happen efficiently through simple one-click confirmations. It was also developing more sophisticated ways to evaluate and optimize AI interactions through its collaboration with Anthropic.